**Which exception invalid UTF-8 raises in C# structured output parsing**

Invalid UTF-8 inside a JSON element began producing `JsonException`, where it previously produced `InvalidOperationException`, with version 13.19.0 of the Anthropic C# SDK on 2026-12-09. Parsing succeeds without an exception in two cases: the target type `T` lacks a property for that value, or the property holds raw JSON as `JsonElement`, `object` or extension data. Reading such a value as a string afterward raises `InvalidOperationException`. The methods involved, which no longer copy the element to a string, are `StructuredOutputModel.FromJsonElement<T>` and `StructuredOutput.Parse<T>(JsonElement)`.